**Our team answers the same kinds of legal inquiries over and over. Does the Legal plugin for Claude draft standard replies, and what happens when a canned reply would be the wrong move?**

The command for this is:

```
/respond
```

It creates templated responses for common inquiries, and the Legal plugin's listing gives data subject requests and discovery holds as examples. On your second point, the plugin includes a skill named legal-response, which generates a reply from the templates that have been configured and has built-in escalation checks for situations that shouldn't use a templated reply. The listing adds that all outputs should be reviewed by licensed attorneys.